For Claude Platform on AWS, one set of ten models supports mid-conversation system messages in both of its APIs: Claude Fable 5.2, Claude Fable 5.1, Claude Fable 5, Claude Opus 5.6, Claude Opus 5.5, Claude Opus 5, Claude Opus 4.8, Claude Sonnet 5.6, Claude Sonnet 5.5 and Claude Haiku 5.5. The feature adds system instructions partway through a conversation. The Messages API takes them as a `role` `"system"` message appended to `messages`, and Managed Agents takes them as a `system.message` event.